**Q: I'm on the EHR integration side. Where does the data behind Claude's ICD-10 connector come from, and what fields are in it?**

On the provider side, Claude's ICD-10 connector accesses a locally stored database of the 2026 ICD-10-CM (diagnosis) and ICD-10-PCS (inpatient procedure) code sets. Those code sets are the ones published by CMS and by the CDC's National Center for Health Statistics (CDC/NCHS). The database holds three kinds of information: the code structure, meaning chapter, category and subcategory; short and long descriptions; and HIPAA transaction validity flags. You see that content in the tool results. For example, `lookup_code` returns both descriptions and the validity status for a code such as "E11.65".